# Why Claude May Not Follow a Loaded Skill

A skill supplies Claude with instructions through a file named SKILL.md. Sometimes the skill loads and the instructions still go unfollowed. Anthropic's "The Complete Guide to Building Skills for Claude" lists four common causes, without tying them to a particular model version.

The first is verbosity. Instructions should be concise and use bullet points and numbered lists, with detailed reference material moved to separate files. The second is burial: critical instructions belong at the top, under `## Important` or `## Critical` headers, and key points can be repeated if needed.

Ambiguous language is the third cause. The guide labels "Make sure to validate things properly" as bad and offers this replacement:

```markdown
CRITICAL: Before calling create_project, verify:
- Project name is non-empty
- At least one team member assigned
- Start date is not in the past
```

For critical validations, the guide adds an advanced technique, which is to consider bundling a script that runs the checks programmatically instead of relying on language instructions. Its reasoning is brief: "Code is deterministic; language interpretation isn't." It points to the Office skills for examples of the pattern.

The fourth cause is what the guide calls model "laziness," and the suggested response is explicit encouragement:

```markdown
## Performance Notes
- Take your time to do this thoroughly
- Quality is more important than speed
- Do not skip validation steps
```

Placement matters for this last remedy. According to the guide, such text is more effective when added to user prompts than when added to SKILL.md.